**What wins for a contractor and for a nonprofit**

Past performance on jobs of similar size and scope is the winning material for a contractor, whereas a nonprofit wins with outcome data and a credible theory of change. Their records differ accordingly. The contractor's stresses set-aside certifications, licensed staff, bonding capacity, NAICS codes and results on comparable contracts. The nonprofit's stresses foundation relationships, audit, board composition, 501(c)(3) status and program outcomes. These are the two shapes of organization profile described, each with an invented example organization, by the grant-rfp-writer skill in Anthropic's Small Business plugin.